**I figured the simulator skill in Claude's Expo plugin just drives the simulator on my own laptop. Have I got that right?**

No. The `eas-simulator` skill targets a remote simulator. According to the Expo plugin's listing in the Claude plugin marketplace, it runs and controls a user's app on a remote iOS or Android simulator hosted on EAS cloud, and it is labelled as an EAS service (paid). The skill's description also carries an instruction: it should be read before running any `eas simulator:*` commands, meaning any command that starts with that prefix. The reason given is that the skill holds the current syntax for those commands.